**Old Claude Code versions and console hooks: do they just refuse to connect?**

*I assumed anyone on an outdated build would be locked out once I added hooks in the Enterprise Admin Console.*

They aren't locked out. The `hooks` and `statusLine` settings that the Enterprise Admin Console delivers need Claude Code 2.1.336 or later. A build older than that skips both settings and keeps using your organization's connection, so the developer works as before, only without your hooks or status line. If you want those older builds to stop starting at all, set `requiredMinimumVersion` in the managed settings on the computer. That key belongs in the computer's own managed settings.